**A single sentence that begins a new skill**

Typing "I need a skill that knows how to analyze customer feedback" into a fresh chat with Claude is enough to get going, and so is "I want to create a skill for quarterly business reviews." Anyone who doesn't know what further material belongs in the request can have Claude advise on it. That opening message is step one of building a Claude skill, a reusable workflow playbook, through conversation.